**Q: I had the impression that the Dynatrace MCP Server only reads data, so it's all queries and lists. Is that so?**

No, the tool list goes beyond queries. The Dynatrace MCP Server in the Claude marketplace, which is deprecated and no longer maintained, also includes five tools whose names begin with send, create or reset:

- `send_slack_message`
- `send_email`
- `send_event`
- `create_dynatrace_notebook`
- `reset_grail_budget`

The three `send_` tools refer by name to a Slack message, an email and an event. Of the other two, `create_dynatrace_notebook` names a Dynatrace notebook as the thing created, and `reset_grail_budget` names a Grail budget as the thing reset. These five appear in the same tool list as query tools such as `execute_dql` and lookups such as `list_problems`.